**What keeps Claude from sending our requests down some other company's tunnel? Is that something I configure?**

That guarantee is on Anthropic's side. In the shared responsibility model for MCP tunnels on Claude Platform, the research preview feature that connects a workspace to private Model Context Protocol servers, Anthropic ensures that Claude sends requests only to tunnels your organization owns. Two more duties sit in the same column. Anthropic handles access control for the tunnel, and it validates your CA certificate before it connects to your proxy, the routing component that runs in your network. Tasks such as guarding tunnel tokens and private keys or configuring OAuth on each server remain with your organization.